If `/voice`, `/mobile`, `/chrome` or `/upgrade` is unavailable for a user's current auth setup, Claude Code hides the command rather than showing it, and it does the same for other slash commands in that position. Likewise, a bare `#123` does not turn into a link, because issue and PR references are clickable only in the form `owner/repo#123`. Both behaviors were introduced in Claude Code 2.1.84.